# Configuration review: `disabledBuiltinTools` in Claude Desktop on 3P

**Goal of the change:** in Claude Desktop on third-party (3P), turn off Claude's search of other chats and tasks and its list of tasks, while the team keeps project chats. In a project chat, Claude starts a thread for each piece of work and reads what the threads write.

**Proposed tool names:**

```json
[
  "mcp__session_info__list_sessions",
  "mcp__session_info__read_transcript"
]
```

**Comment 1, blocking.** These names do stop the search and the list of tasks, but `mcp__session_info__read_transcript` removes project chats too. Replace both with one name:

```json
[
  "mcp__session_info__conversation_search"
]
```

**Comment 2, check versions.** The replacement turns off both the search and the list of tasks only in Claude Desktop 20.3155.0 or later. On an earlier version it turns off only the search, so the list of tasks keeps working there.

**Comment 3, what stays readable.** With the replacement in 20.3155.0 or later, Claude still reads a project's threads in its project chat. From 20.12914.0, Claude in a thread can read the thread's project chat and that chat's other threads as well, even with this name listed.

**Comment 4, artifacts.** With either of the originally proposed names listed, Claude in a chat can't open the live artifacts, designs, and slide decks that other sessions made, while Claude in a task still can. The replacement has the same effect on chats in 20.3155.0 or later, so tell users to expect it.